**Claude signed off with "the build is running", and now the build is done**

There is no tool call to answer and the user has said nothing new. On the Claude Messages API, your application can send a `user` message holding just the build's outcome:

```json
{ "type": "tool_result", "tool_use_id": "toolu_01", "content": "Job 21 finished: build passed." }
```

This works because Claude ended its turn with a response that wasn't empty, and an empty one would rule it out. Different rules govern a response where a server tool call or MCP connector call still lacks its result. Async tools call this standalone block a late result.